# What the API adds to and removes from a Claude Sonnet 5.6 conversation

The text that Claude Sonnet 5.6 reads is not always identical to the request that a developer sends. The API inserts one item, and it can take away two others.

**An inserted note.** Every request to Claude Sonnet 5.6 carries a short note in the system prompt that gives the model its approximate writing speed. The API adds it even when the request has no system prompt, and there is no request parameter that disables it. Claude Sonnet 5.6 might repeat the note or bring up its speed in a reply. The note's text is free of charge, yet it still takes up room: it counts toward the context window and toward any task budget on the request.

**Cleared tool results.** Context editing, a beta feature, can remove old tool results from a conversation. Claude Sonnet 5.5 receives a warning before the clearing happens. Claude Sonnet 5.6 receives none, so a developer who uses context editing should confirm that the agent stores any result it will need while that result is still present.

**Dropped thinking blocks.** A thinking block is the part of a response that carries the model's reasoning. Blocks written by Claude Sonnet 5.6 carry over to one other model, Claude Opus 5.6. When a conversation moves to any other model, the API drops those blocks from that request. The application should still keep them and send the full history on each turn, because Claude Sonnet 5.6 can read its own blocks again if the conversation returns to it.

None of the three produces an API error, so an application that watches only for failed requests won't detect them.